**`storage_attached_during_archive` (Claude API, Archive Workspace)**

`storage_attached_during_archive` is an error code that the Claude API's Archive Workspace endpoint returns with HTTP status 409, as the value of `error.details.error_code`. It means that the Workspace was archived, but External Storage was attached to it during the archive and is still attached. To detach the External Storage, archive the Workspace again with `POST /v1/organizations/workspaces/{workspace_id}/archive`, as a caller that has the `data-controls:external-storage:attach` permission.